**Will Anthropic-signed grants still be issued after we move Claude Managed Agents in-house?**

*Our internal services accept workload authorization grants that Anthropic signs for our hosted agents. I'm assuming the self-hosted server passes those through unchanged. Can someone confirm before I close the ticket?*

Keep the ticket open, because that assumption doesn't hold. Workload authorization grants signed by Anthropic aren't available on a self-hosted Claude Managed Agents server. In that setup, your server is its own token issuer.

The replacement is to have your server sign a token for each agent. Any part of your design that expects Anthropic's signature on a grant needs another look before the move, since the signer is now the server that you run.